**The upgrade failed overnight: what now?**

An operator returns to find that an upgrade of self-hosted Claude Managed Agents failed, and on Kubernetes the log of the schema change has already vanished. Another `helm upgrade` run gives a fresh chance to read that log, as long as the operator looks while Helm is waiting. Once the logs reveal the cause and it's corrected, the new release gets started once more. All of this works because the step that changes the schema, the database migration, can safely run again.